**Q: The machines our Claude Code orchestrator spawns are pretty big. Should I raise `--capacity` so each on-demand runner takes several sessions?**

Keep spawned runners at `--capacity 1`. With on-demand runners in self-hosted environments, the orchestrator runs your `spawn-runner` hook per spawn request, and the new runner registers with a single-use JWT called a work order. A session-bound work order registers exactly one runner, bound to that one session. A higher capacity only adds slots that never receive work, and the runner logs a warning about it at startup.

Pre-warming work orders, sent when `--min-idle` is set, register differently: that standby runner isn't bound to a session and claims queued work like a fixed-fleet runner. Self-hosted environments are in public beta on Team and Enterprise plans.